**Q: Can Claude Code generate starter files for hooks and skills when I create a plugin, or do I write those from nothing?**

It can generate them. Pass `--with` to `claude plugin init`, followed by one or more components. The accepted values are `skills`, `agents`, `hooks`, `mcp`, `lsp`, `output-style`, and `channel`.

```bash
claude plugin init my-helper --with skills hooks
```

After writing the files, Claude Code validates them and prints `Created plugin "my-helper" at ~/.claude/skills/my-helper`. The output then shows the id that the plugin loads as, along with the `claude plugin disable` command that turns it off. Check the spelling of each component: an unknown `--with` value makes the command exit `1` without writing anything.